**I built a Claude plugin for our weekly report. How can my colleagues get it?**

If you're on a Team or Enterprise plan, you have two routes for a plugin you created: share it with specific people, or publish it to your organization.

Sharing fits when you have particular colleagues in mind. The plugin appears in their list of plugins and stays there for as long as you share it; if it shows up turned off, they open it and turn it on. Publishing to your organization creates a published copy, and while that copy is live in your organization, your plugin's page shows its organization usage figures.